**Q: Claude apps gateway: `/readyz` drops whenever Postgres fails over. Any way to ride it out?**

Set `store.readiness_grace_seconds` in the gateway configuration. Claude Code 2.1.282 (September 24, 2026) added this option to the Claude apps gateway so that `/readyz`, the gateway's readiness endpoint, can stay ready through a short Postgres outage. A database failover is the kind of event it was added for. The option gives readiness a grace period measured in seconds, and its purpose is brief interruptions of the Postgres database rather than long outages. It is available from the 2.1.282 release onward.